**Q: Our operations lead says Tines 3B is pitched at teams across the whole company, and that it isn't just for one department. Does that match how it describes itself?**

Yes, your operations lead has it right. The Claude Marketplace listing for Tines 3B calls the product "the complete environment for enterprise AI." It says the platform gives teams across the organization a secure way to build, deploy and operationalize software. The listing adds that those teams can put AI to work across three things: their business systems, their data and their organizational knowledge. IT and Security teams do appear in the description, but as the groups that use Tines' infrastructure and controls to support that software at scale.